**Q: I wrote one helper for Claude's text editor tool that rejects any call whose `path` isn't an existing file. Seemed safe. Is it?**

That check is too strict, because `path` shifts meaning with the command. All four commands of `str_replace_based_edit_tool` include it, but they point at different things:

- For `view`, it names a file or a directory. A value such as `src/` is a valid request for a directory listing.
- For `str_replace` and `insert`, it names the file to modify.
- For `create`, it gives the location where a new file should be created, such as `test_primes.py`.

Your helper would therefore refuse directory views and the new files that `create` is meant to write. Read `command` first, then interpret `path` according to it.